When agents carry on with software work and no humans are on the virtual factory floor, the process is called a dark factory. Simon Willison popularized that name, according to "How Datadog built a 'universal machine tool' for Claude Code," which Anthropic published on July 21, 2026. Datadog's example is the dark factory for its streaming service Helix, in which its Temper kernel plays three roles.